In a pull request for a language-learning app's curriculum agent, a contributor proposes subtracting used tokens after every tool call and telling Claude Sonnet 5.6 what is left. The agent resends its full history each time and depends on prompt caching, which reuses prompt prefixes to cut cost and latency.

The reviewer should decline. With a task budget (beta, Messages API, header `task-budgets-2026-03-13`), the server already shows Claude a countdown for the agentic loop. Lowering `task_budget.remaining` on each follow-up request changes a value, and that invalidates any cache prefix containing it. Setting the budget once on the initial request and leaving it unchanged preserves caching. In Python:

```python
output_config = {"task_budget": {"type": "tokens", "total": 100000}}
```

`remaining` is meant for code that compacts or rewrites history. There it is updated only when the history is replaced, and the resulting value is passed on every request.